**Where are the terms for offering ZDR to end customers?**

*I've been told to find Anthropic's agreement for passing zero data retention on to our customers. Where does it live, and what if nothing's there?*

Open Anthropic's Verification Portal at https://portal.anthropic.com/programs/platform-terms and look under **Platform Zero Data Retention terms** for terms covering your end customers' traffic. If your organization is on Claude Platform on AWS or Claude Models on Google Cloud (Anthropic managed), open the portal from the Claude Console.

When no terms appear, put three questions to your account team: whether you can offer zero data retention (ZDR), which terms apply, and how to accept them. Companies without an account team should ask the Anthropic sales team at https://claude.com/contact-sales.